**Parser downstream chokes on anything off-schema. Which Claude feature is an actual guarantee?**

Structured outputs. It gives you guaranteed, schema-validated JSON from Claude in the Messages API, making the response follow the schema that you supply. A format described in the system prompt is only an instruction, and your code has to check the resulting text.

An `enum` in the schema also limits a value to fixed options, apart from capitalization on Claude 5.5 and earlier models.

Watch one conflict on Claude 4.5 and earlier models, which accept a prefill (text you write in a final `assistant` message for Claude to continue). If a request has a prefill and also sets `output_config.format`, the API returns a 400 error. End `messages` with a `user` message instead.